**Code review: an upload request returned to Claude**

The change under review adds uploads to a remote MCP server listed in Claude's Connectors Directory, using the experimental extension `io.modelcontextprotocol/files` (breaking changes are expected). The MCP server receives the bytes itself. This is its answer to Claude's first `tools/call`, for a file whose `id` is `file-1`:

```json
{
  "result": {
    "resultType": "input_required",
    "requestState": "...",
    "inputRequests": {},
    "_meta": {
      "io.modelcontextprotocol/files": {
        "uploads": [
          {
            "fileId": "Q3 report.pdf",
            "url": "https://upload.example.com/u/01JD3V7K2M?sig=...",
            "headers": { "Content-Type": "application/pdf" },
            "credentials": "omit"
          }
        ]
      }
    }
  }
}
```

**`inputRequests`.** Remove it. Claude refuses an upload request that asks for other input as well.

**`fileId`.** This holds the file's name. It has to be the file's `id`, here `file-1`.

**Method and header.** No `method` is set, so Claude will send a `PUT`. If the route expects `POST`, set `method` to `"POST"`. Because this server takes the upload itself, change the header to `Content-Type: application/octet-stream` so the JSON parser leaves the body alone.

**`resultType`.** `input_required` is right. An earlier form of the extension used `upload_required` with `uploads` directly in the result, and Claude still accepts that form too.

**`requestState`.** The author says that this string, which Claude echoes back unchanged on the second call, is bound to the access token. Drop the token, which can change between calls. Bind it to the tool name, arguments, each target, and the signed-in user's ID, and record that an upload request was issued.

**Second call.** The author plans to send a new upload request if the file is missing then. Don't answer the second call with another upload request. Also keep the upload URL and `requestState` out of results and errors.